**Q: I figured I'd leave Claude Code on max effort permanently, since more reasoning is always better. Any reason not to?**

Yes: max burns through your usage limits faster, so activate it per session instead of leaving it on. Effort levels in Claude Code are chosen with the `/effort` command, and the two deep-reasoning levels serve different jobs.

For complex coding and agentic work, switch to **xhigh**. It gives deeper reasoning than the high level without the full token cost of max.

Save **max** for hard debugging or architecture decisions, where you want Claude to reason for as long as it needs. For example, turn on max for a session spent on a stubborn bug, and use xhigh for a complex implementation task.